Autocomplete in Raj's editor suggested fields that promised a token count for each built-in tool and each part of the system prompt. He built a table around them for his code-review agent, and the table stays blank in every run.

His code isn't at fault. The TypeScript Agent SDK's `SDKControlGetContextUsageResponse` type declares `deferredBuiltinTools`, `systemTools` and `systemPromptSections` as optional fields, but all three are absent from the response that `getContextUsage()` returns. Raj should not build on them. What he can read are per-category totals in `categories`. On Agent SDK v0.3.304 or later, rows have an optional `id`, and the listed values include `system_prompt`, `system_tools` and `system_tools_deferred`.

```typescript
// q is the Query object that query() returned
const usage = await q.getContextUsage();
const tools = usage.categories.find((c) => c.id === "system_tools");
console.log(tools?.tokens);
```